# Interview prep: explaining Workload Identity Federation on Claude Platform

**"When would you propose it?"**
I would propose it when the organization already operates an identity provider, such as AWS IAM, Google Cloud or another standards-compliant OpenID Connect (OIDC) issuer. Workloads then use that provider's short-lived OIDC tokens to authenticate to the Claude API, and nobody has to mint, store in CI or rotate a static secret that could leak.

**"Whose identity does the workload use?"**
It acts as a service account (`svac_...`), a named principal that is not a person and has no email, password or Console login. A workspace API key is itself a credential, whereas a service account holds credentials: service account keys and federated tokens act as it. The name makes it easier to audit which workloads acted as which account.

**"What links a provider's JWT to that account?"**
A federation rule (`fdrl_...`) does. Its match part sets the conditions the JWT must satisfy, its target part names the service account, and its authorization part sets the OAuth `scope` and `token_lifetime_seconds` for the token Anthropic mints.

**"A provider is registered once as an issuer and has twelve rules. Which one applies?"**
The client decides. An issuer can have many rules, for example one for each team, namespace or permission level, and the exchange request specifies a rule by ID. Anthropic verifies the JWT against that rule's match criteria and performs no search across the other eleven.

**"Which rate limits apply after switching from an API key?"**
A federated token is scoped to one workspace and follows that workspace's rate limits and usage attribution, the same as an API key. If the token is scoped to the workspace the old key used, that workspace's limits still govern it.